Jun Tsuji's session on the democratization of software development was billed as the close of Day 1 of a Code with Claude event. Its announced subjects were what the lowered barrier to building software means for Japan and how to get more involved in the Japanese Claude Community. The session drew on two things: the global Built with Opus hackathon, and the way companies are adopting AI both top-down and bottom-up.